**Q: I added `allowManagedHooksOnly` to our repo's project settings to lock the team down, and nothing changed. What did I miss?**

The key is in a file where it does nothing. Claude Code reads certain keys only from a managed source, meaning the settings your organization deploys, such as a `managed-settings.json` file in the system directory. Placing them in user or project settings files has no effect. Two examples are `allowManagedHooksOnly`, which restricts which hooks run when `true`, and `allowManagedPermissionRulesOnly`, which limits which permission rules from developers' settings apply.

Put them in managed settings instead:

```json
{
  "allowManagedHooksOnly": true,
  "allowManagedPermissionRulesOnly": true
}
```

To find out whether some other key is managed-only, check the Scope column of the Claude Code settings reference index.